A leader evaluating a coding agent for enterprise readiness can check six things: whether the model refuses when it should, whether actions get automatic inspection outside the model before running, whether the environment bounds the blast radius, whether policy can be locked centrally, whether the code the agent writes is secure, and whether an incident can be reconstructed. Anthropic sets these out as "Six questions for every coding agent" in "The enterprise guide to securing coding agents."